A reviewer at a car-wash subscription service flags a pull request. It defines an agent for Claude Managed Agents in Terraform, yet nothing in it opts in to the preview API, and he assumes the author forgot.

The author didn't. In the Anthropic Terraform provider, every resource type with `beta_` in its name, such as `anthropic_beta_agent` or `anthropic_beta_environment`, calls a beta API. The provider itself sends any beta header that every call to that API needs, so the configuration doesn't have to repeat it.

The reviewer should still check for extra headers. Sometimes a single argument needs a beta header of its own, and the provider doesn't count that among the always-needed ones. The author lists such a header in the resource type's `betas` argument, if the type has one. The type's reference page on the Terraform Registry shows its arguments.